A tmux window that is larger than the iTerm2 window around it stops a Claude Code mod's `Image` element from drawing its picture, and the dimmed `alt` text shows instead. The remedy is to make the tmux window fit and afterwards restart Claude Code. To find out whether size is the problem, run this command in that tmux window; an output of `1` means the window is too big:

```bash
tmux display-message -p '#{window_bigger}'
```